To study how much the Claude API is being used and what that use costs, a developer can retrieve the figures programmatically. The Admin API is the interface that gives access to this usage and cost data. A guide to accessing and analyzing it appears in the Claude Cookbook, dated August 2025, as the "Usage & cost Admin API cookbook."